`message._request_id` and `raw.headers.get("request-id")` are the two ways to read a Claude API call's request ID in the Anthropic Python SDK. The first works on the normal response object returned by `client.messages.create`. The second works on a raw response, which you get by calling through `.with_raw_response`, and reads the `request-id` header directly.

```python
message = client.messages.create(...)
print(message._request_id)

raw = client.messages.with_raw_response.create(
    model="claude-opus-5-6",
    max_tokens=1024,
    messages=[{"role": "user", "content": "Hello"}],
)
print(raw.headers.get("request-id"))
```